Sales reps too often learned critical conversations on live customer calls instead of in structured, repeatable practice, in the view of CTO Derek Sessions. Before AI simulations, teams had classroom sessions, recorded examples and the occasional roleplay led by a manager, which was costly in manager time and gave feedback that varied from coach to coach. Reviewing calls with analytics looked backward only. Leaders in enablement could see little about who practiced, how they did, or whether teams adopted new messaging. This is the problem that Anthropic's case study sets out for Sessions's company, Yoodli, which offers AI roleplays built on Claude.